Showing a sender that their message has arrived is done, in the Telegram plugin for Claude Code, by placing an emoji reaction on it. Telegram accepts only emoji from a fixed whitelist, such as 👀 or 👍, so other choices do nothing and give no error. The first command below turns the reaction on, and the second, with an empty string, turns it off:

```
/telegram:access set ackReaction 👀
/telegram:access set ackReaction ""
```

Both write to the `access.json` key `ackReaction`.